From a handler function to Claude's last reply, the Go SDK's beta tool runner needs three steps. First comes the tool, built with `toolrunner.NewBetaToolFromJSONSchema("search_documents", "Search documents for relevant information.", handler)`, whose error must be checked. Second, `client.Beta.Messages.NewToolRunner` receives that tool inside a `[]anthropic.BetaTool`, along with `anthropic.BetaToolRunnerParams`. Third, the resulting `runner` is driven to the end, and the final message comes back from `RunToCompletion`:

```go
finalMessage, err := runner.RunToCompletion(ctx)
if err != nil {
	log.Fatal(err)
}
fmt.Println(finalMessage)
```